**Get Cost Report in the Claude API: a reference briefing**

Get Cost Report is an endpoint of Anthropic's Claude API that reports an organization's spending on that API. It is called with the HTTP method GET at this path:

```
GET /v1/organizations/cost_report
```

Anthropic's API reference describes the endpoint in one sentence: "[Legacy] Get a report of your organization's Claude API costs in USD, aggregated into daily buckets." Each part of that sentence fixes one property of the report.

- **Subject.** The report covers Claude API costs.
- **Scope.** The costs are those of an organization, which matches the `organizations` segment in the path.
- **Currency.** Costs are reported in USD, meaning United States dollars.
- **Granularity.** Costs are aggregated into daily buckets. A bucket is a span of time whose costs are grouped together, and here each bucket covers a day.
- **Status.** The description opens with the label "[Legacy]".

The endpoint is documented under the title "Cost Report" on platform.claude.com, at `https://platform.claude.com/docs/en/api/beta/organization/cost_report`. A developer looking it up will meet two similar paths there: the documentation URL uses the singular `organization`, while the API path uses the plural `organizations`. Both end in `cost_report`, written with an underscore.